Runner retries touch two numbers in `/claude-api hillclimb`, the loop for improving a Claude-powered app against a fixed eval. The first is the score: grading is strict per attempt, so a case that passes only after a retry counts as a fail, unless the app's owner decides otherwise. The second is cost: the additional attempts have to show up in cost accounting and must not be silently absorbed.